Restorable checkpoints let a long-running agent return to an earlier state, and a history of changes shows a later session what earlier ones accomplished. One tool supplies both for Claude: git. Anthropic's guidance for current models, which include Claude 4.6 and later models and Claude Haiku 4.5, notes that Claude's latest models are especially good at tracking state across multiple sessions with it, and lists using git among its state management best practices.